Paraphrase recall, in the contracts skill of Anthropic's Claude for Healthcare plugin, measures whether an extraction model finds facts a keyword reader misses, such as "carrying charge" written for "late fee". The skill's README concludes that it is a matter of model capability. Small models read past disguised vocabulary, it says, and no downstream pass can recover what was never extracted. The measured scores ran from 100% for opus down to 72% for haiku.